**The project tags beta in the Claude Admin API**

Project tag management in the Claude Admin API has beta status and is tied to the beta header `ce-project-tags-2026-10-09`. Its endpoints, which read tag keys, add values and set tags on projects, share one URL prefix. Each endpoint path is appended to that prefix:

```text
https://api.anthropic.com/v1/organizations/apps
```

The path `/project_tag_keys`, for example, becomes `https://api.anthropic.com/v1/organizations/apps/project_tag_keys`.